# Parents in the Notion API

Anthropic's claude-tag-plugins repository holds plugins that connect the @claude agent to common SaaS services. Its notion-api skill includes an endpoint and object reference for the Notion API, written for `Notion-Version: 2025-09-03`. One idea in that reference applies to every kind of object: everything in Notion has a `parent`, a small JSON object that records what the object sits under.

The reference states a rule about timing. A caller sets the parent once, at the moment of creation, and the API cannot change it afterward. Placement is therefore decided in the create request. The update body for a page reflects this: `PATCH /pages/{id}` takes `{properties?, archived?, icon?, cover?}`, and `parent` is not among those fields.

A parent object has a `type` and a second key named after that type. The reference lists five types:

- `data_source_id`
- `database_id`
- `page_id`
- `block_id`
- `workspace`

The first four carry the ID of another object. The fifth carries a boolean in place of an ID:

```json
{"type": "workspace", "workspace": true}
```

An object with this parent is top-level. The workspace parent is read-only, so the API does not allow an object to be created at the workspace level. A caller can see this value when reading a top-level object but cannot use it in a create request. For a new page, `POST /pages` takes one of two other parents: a `data_source_id` for a row or a `page_id` for a sub-page.